**My size report breaks on some list entries**

*Python, Claude Managed Agents memory store. I read `m.content_size_bytes` on every item from `memories.list`, since every item is a file, right? Some items don't have it.*

Not every item is a file. A listing of a memory store (public beta) mixes `memory` entries, which are the stored text files, with `memory_prefix` entries, which are directory-like nodes. Only `m.path` is available on a prefix. Branch on `m.type` first, and read `m.path`, `m.content_size_bytes` and `m.content_sha256` only in the memory branch:

```python
for m in client.beta.memory_stores.memories.list(store.id, path_prefix="/"):
    if m.type == "memory":
        print(f"{m.path}  ({m.content_size_bytes} bytes, sha={m.content_sha256[:8]})")
    else:  # "memory_prefix"
        print(f"{m.path}/")
```

Size and hash are metadata, so the default `view="basic"` is enough for this report.